Customer-managed encryption keys (CMEK) limit which features Claude Mythos 5.2 (`claude-mythos-5-2`) offers. In an organization with CMEK, strict tool use (`strict: true`) and JSON outputs aren't available for this model. Forced `tool_choice` (`any` or `tool`) is no option either, since Claude Mythos 5.2 returns a 400 error for it. The pattern that remains has three parts: leave `tool_choice` at `auto`, include an explicit instruction telling the model to call the tool, and validate the tool input in your own code.